**I'm building a task list on the TypeScript Agent SDK. Which message tells me that something started, and whether it's a shell command or a subagent?**

Use `SDKTaskStartedMessage`, emitted when a task begins, with `type: "system"` and `subtype: "task_started"`. Its `task_type` names the kind of task, for example:

- `"local_bash"`: Bash commands and Monitor watches
- `"local_agent"`: subagents
- `"mcp_task"`: background MCP tool calls
- `"remote_agent"`

You always get `task_id`, `description`, `uuid` and `session_id`. The optional fields are `run_id`, `tool_use_id`, `subagent_type`, `task_type`, `is_backgrounded`, `spawn_depth`, `parent_task_id`, `workflow_name`, `prompt` and `ambient`. Since `task_type` is itself optional, handle messages that omit it.